# Comparing Setup Across Claude for Legal Plugins

In Anthropic's Claude for Legal, the cold-start interview is the first thing to run in any plugin. It asks how the practice works, reads seed documents and writes a `CLAUDE.md` practice profile that the plugin's other skills read. The focus of the interview differs by plugin.

| Plugin | Focus of the cold-start interview | Practice-level workspace command |
|---|---|---|
| legal-clinic | Professor setup: practice areas, jurisdiction, supervision style | None listed |
| commercial-legal | The team's commercial contracts practice | `/commercial-legal:matter-workspace` |
| corporate-legal | House cold-start, with an optional deal kickoff | `/corporate-legal:matter-workspace` |
| employment-legal | Jurisdictions and escalation rules | `/employment-legal:matter-workspace` |

The clinic professor has a second setup command. `/legal-clinic:build-guide` creates a practice-area guide that addresses intake, pedagogy posture and review gates.

Corporate teams can add a flag to kick off a deal:

```
/corporate-legal:cold-start-interview --new-deal
```

The `--new-deal` flag is optional, and the command runs the house cold-start.

For employment lawyers, jurisdiction shows up again in the commands that follow setup. `/employment-legal:wage-hour-qa` offers jurisdiction-aware wage/hour and employment Q&A, and `/employment-legal:worker-classification` classifies a proposed engagement against the state test. Two more commands cover the start and end of employment: `/employment-legal:hiring-review` reviews offer letters and restrictive covenants, and `/employment-legal:termination-review` reviews a termination with high-risk flag detection.

The three matter-workspace commands in the table share one job, which is managing matter workspaces at the practice level.